If a desktop driver's screenshots differ in size from the real display, the driver has to convert in both directions. Values arriving for a tool like `left_click` get scaled to display pixels, and the pointer location returned by `cursor_position` goes back in screenshot pixels, rounded to `int`. The capture size must not change during a session. These rules come from how the Anthropic Python SDK's beta `computer_toolset_20260801` defines coordinates: the model sends each one in full-screenshot pixels, even after viewing a `zoom` image.